**Getting meeting details into call-prep and weekly-prep-brief**

All external meetings scheduled in the next 7 days are what the weekly-prep-brief skill fetches, while the call-prep skill needs the names of attendees at upcoming meetings. Both skills belong to the partner-built Common Room plugin (anthropics/knowledge-work-plugins on GitHub), and both can get this information in one of two ways. Without a connected calendar, they ask the user to supply meeting details manually. With one, they take the details from the plugin's optional `~~calendar` connector.